The "sharing rules" file is a personal list, made with Claude in the Claude Academy beta course AI Fluency for Scientists, of which research material to share with an AI tool, change first, ask about first, or not share. After downloading it, the learner should keep it somewhere easy to find, because it is given to Claude later in the course.